Archive a vault that holds three credentials in Claude Managed Agents (beta), and the webhook events number four: one for the vault and one for each credential in it. The vault-level event is `vault.archived`, and the per-credential ones are `vault_credential.archived`. Deletion follows the same pattern with `vault.deleted` and `vault_credential.deleted`. A handler should not assume that a credential event means the whole vault was affected, since archiving or deleting a credential directly fires those credential events too.